# Code review: a Kubernetes deployment of the Claude Code self-hosted orchestrator

A pull request changes the pod for the orchestrator, the process that starts on-demand runners in a Claude Code self-hosted environment (public beta, Team and Enterprise plans). It adds two flags to the start command and leaves the pod's existing `httpGet` liveness probe in place:

```bash
claude self-hosted-runner orchestrator \
  --environment-secret-file /etc/claude/environment-secret \
  --hooks-dir /etc/claude/hooks \
  --shutdown-drain-sec 70 \
  --health-host 127.0.0.1
```

**Comment 1: the motive is sound.** By default the orchestrator serves `/healthz` and `/metrics` on every network interface, and neither endpoint asks for credentials. `--health-host 127.0.0.1` restricts them to loopback. Another container in the same pod shares that loopback interface and can still read both.

**Comment 2: the probe will fail.** Clients that reach the health port over the network stop working once the flag is set, and Kubernetes restarts a container whose liveness probe fails. Any `httpGet` or `tcpSocket` probe of that port must become an `exec` probe that requests `127.0.0.1`:

```yaml
livenessProbe:
  exec:
    command: ["curl", "-fsS", "--noproxy", "*", "127.0.0.1:8080/healthz"]
```

Port `8080` is the `--health-port` default. Please confirm that the image contains `curl`, and retain `--noproxy "*"`, which makes `curl` disregard proxy variables such as `http_proxy`.

**Comment 3: where does Prometheus run?** List every client of the health port before merging. If Prometheus scrapes from a different pod or host, drop the flag and restrict the health port with our own network controls.

**Comment 4: the grace period is missing.** `--shutdown-drain-sec` gives running `spawn-runner` hooks time to finish after `SIGTERM` and requires Claude Code v2.1.299 or later. At default settings, a drain of 70 goes with an 85-second stop timeout:

```yaml
terminationGracePeriodSeconds: 85
```